A developer who prefers an editor or a shell does not have to move to the Code tab in Claude Desktop to use Anthropic's coding agent. VS Code users can get an extension, people on JetBrains tools can get a plugin, and those who work at the command line can use the terminal CLI. The choice changes only the surface, because the agent behind each option is the same Claude Code.